A wholesale bakery runs its oven-scheduling tools on a server that Claude reaches from outside. One morning an intern's script, running on another machine on the same network, sends a request to the gateway process and gets schedule data back without logging in.

That gateway is the proxy of an MCP tunnel in Claude Enterprise, the component that decrypts requests from Anthropic and forwards them to MCP servers. The result is expected: the proxy doesn't authenticate its caller, so any process that can reach it can reach the MCP servers behind it, and that includes processes inside the bakery's own network. The tunnel doesn't authenticate itself to those servers either, so the scheduling server can't treat arrival through the proxy as a credential.

The check belongs on the server. Require OAuth on each MCP server so that every caller has to sign in.